Rafael is a developer whose agent definition has stopped behaving as intended after a round of edits. He needs to review the file, fix it and ship the corrected version.

The Agentforce ADLC plugin in the Claude marketplace has a skill for hands-on work of this kind, called `agentforce-generate`. It builds, modifies, audits, repairs, optimizes, debugs and deploys agents with Agentforce Agent Script, the form in which `.agent` files are written. Its triggers include a user creating, reviewing or changing `.agent` files or `aiAuthoringBundle` metadata.

Rafael's task matches those triggers directly, since he is reviewing and changing an `.agent` file. The auditing, debugging, repair and deployment he needs are all among the things `agentforce-generate` is described as doing, so one skill spans his job from diagnosis to release.